Two developers share an office and reach Claude Code through their employers' LLM gateways, the proxies between Claude Code and the model provider. Omar's key expires on a schedule, so he copies a new one from the vault by hand. Hana received a single key string that never changes, and she wonders whether she needs whatever fixes Omar's problem.

Omar needs an `apiKeyHelper`. It is a command that Claude Code runs to fetch the gateway credential, instead of reading it from a static environment variable. A helper fits when the credential expires on a schedule, when it comes from a vault or SSO command, or when an administrator says to configure one.

Hana can skip it. For a fixed string that is set once, the credential environment variable, `ANTHROPIC_AUTH_TOKEN` or `ANTHROPIC_API_KEY`, is all that Claude Code needs.